The `createStream` method lives on `$client->messages` in Anthropic's PHP SDK and starts a streamed Claude API request. It returns a stream whose events are read in a `foreach` loop. Its named parameters are written in camelCase, so the output limit is spelled `maxTokens`. This form of the call requires SDK v0.5.0 or newer, as v0.4.0 and earlier used a single `$params` array.

```php
$stream = $client->messages->createStream(
    model: 'claude-opus-5-6',
    maxTokens: 64000,
    messages: [
        ['role' => 'user', 'content' => 'Write a haiku'],
    ],
);
```